In-process MCP servers made with `createSdkMcpServer()` in the TypeScript Agent SDK have two fields devoted to them in the initialize exchange with Claude Code, and an application leaves both alone: it doesn't set them and doesn't read them. One is on the response and is a record whose values are `"parked"`, `"already_connected"`, `"protocol_version_mismatch"`, `"malformed"` or `"not_honoured"`. The other is on the request. The request field is `sdkMcpServerManifests`, and the response field, part of `SDKControlInitializeResponse`, is `sdk_mcp_manifests_parked`.